**Change request: a Cloud KMS key for our EFS records (`us` and `global`)**

*Purpose.* We serve Claude to end customers from Google Cloud with Enterprise Frontier Safeguards (EFS, in beta), which stores retained prompts and responses in our buckets. A key of our own is optional. We want one so that we can cut off access to the encrypted records.

*Limits.* Readable text copies and Safety Cases aren't covered by this key; they rely on the bucket's own encryption.

*Risk.* Whoever disables the key also stops our end customers' requests.

*Sequence.* Steps 1 and 2 belong to the cloud team, steps 3 and 4 to the Anthropic organization admin.

1. Create a key ring and key. One key may serve several regions, so a single key is enough for both. `LOCATION` has to fit our data residency rules.

```bash
gcloud kms keyrings create KEY_RING \
  --project=KEY_PROJECT_ID --location=LOCATION

gcloud kms keys create KEY \
  --project=KEY_PROJECT_ID --keyring=KEY_RING --location=LOCATION \
  --purpose=encryption --protection-level=hsm
```

2. Grant the EFS key service two roles in each region that the key serves, which makes four bindings here. The service account address differs by region: `ar-us`, `ar-eu` or `ar-global`.

```bash
for region in ar-us ar-global; do
  for role in roles/cloudkms.cryptoKeyEncrypterDecrypter roles/cloudkms.viewer; do
    gcloud kms keys add-iam-policy-binding KEY \
      --project=KEY_PROJECT_ID --keyring=KEY_RING --location=LOCATION \
      --member=serviceAccount:cmek-service@pinnacle-antfort-$region.iam.gserviceaccount.com \
      --role=$role
  done
done
```

3. Register the key with Anthropic and keep the returned ID, which begins with `ekey_`.
4. Supply that ID for each region in the data controls API, the call that tells Anthropic which buckets and keys to use.